**Q: My agents are already built on Retell. A colleague says I can pull them into ThunderPhone from Claude instead of starting over. True?**

Your colleague is right. The ThunderPhone connector, which gives Claude access to your ThunderPhone workspace, can import existing agents, and Retell is one of the four names that ThunderPhone's listing gives for this. The others are Vapi, ElevenLabs and Bland. Importing is an alternative to the connector's other way of getting an agent, which is having Claude create one from a plain-language description. ThunderPhone itself is a voice AI platform for phone agents that answer and place real calls, and its connector is listed in the Claude marketplace on claude.com.